Advisor and orchestrator are the two multimodel strategies Anthropic measured on Claude Platform. The advisor, a second model giving advice, added about 1.4 extra calls per attempt on coding for a small gain that may be chance, and it lost quality on chart reading. The orchestrator delegates to subagents, up to 25 at a time. With subagents on the next model down, it cost about a third less than the orchestrator's model alone at default effort, with no measurable loss. That result covers work larger than one context window; routine work should be measured first.